**My client implements a tool that sends an email. Anything to watch for when agents in a workflow run start calling it?**

Two things matter. First, in Claude Managed Agents (beta) you answer the tool calls of a run's threads from the primary stream, which is the session's event stream. If you want to see what a worker is doing, you can list, read, and stream its thread as you would any child thread.

Second, a run can create more than one thread for the same piece of work, so your tool may be called twice for what is really one job. Make it safe to call twice. For email, that could mean recording which messages have gone out and skipping a repeat.